A warehouse company built its own inventory service with an API. Staff paste stock counts into Slack by hand so Claude can answer questions about them, and the IT lead would prefer that Claude look the numbers up itself without being able to change them.

Claude Tag (Claude in Slack channels, on Team and Enterprise plans) handles this with a connection inside an access bundle, the package of access attached to the organization, a workspace, or a channel. Open the bundle and use `Add` under `What's in it`. There you pick a service, or choose `Custom connector` for anything with an API, which covers a home-built system. The connection's `Edit` then narrows what it may do by HTTP method and path, so the lead can limit it to lookups.

The service must be reachable from the internet. Owners manage bundles, as can a Claude Tag admin on Enterprise.